Signing in, looking up competitor ads, generating images and working through Claude Code were the first capabilities the QuickDesign command-line tool shipped. Login used browser OAuth, with tokens as a fallback; ad research came through `spy` and image generation through `image`; and a skill let Claude Code use the tool. The project's README roadmap groups these under v0.1 of @quickdesign/cli and checks that version off as done.